**Q: I'm new to managing Claude Code for a team. If I deny a tool in managed settings, does it still show up in the list of tools the model sees?**

With the sec-default mod (Claude Code's security default for organizations) seated, it comes off the list. At `tool.list`, whose answer is the session's tool pool, a `permissions.deny` rule in managed settings that is a whole tool or names a server removes that tool from the answer. A name that some hook added and that reads as the denied tool or server is removed too. This applies in every case except `allowModsToOverrideDenyRules`.